Two teams in one company can end up building the same thing with Claude, because what one employee makes usually reaches only its maker and the people it was directly shared with. Anthropic gave this as the problem behind a feature for Team and Enterprise companies: a page where an employee checks first for an existing artifact (something created by describing it to Claude) and then builds on that original. The feature is the company Explore page.